**Reject, drop, or leave it to the model**

Three paths exist when a Claude API request carries thinking whose prefix (`system`, `tools`, and earlier messages) has changed. The API can refuse it with a 400 error identifying the first invalid block. It can remove the invalid blocks and complete the request. Or the model's default can apply: Claude Fable 5.2 gives a 400 error, Claude Fable 5.1 may or may not, and Message Batches API items get no error. The first path is the value `"error"`, the second is `"drop_block"`, and the third is an unset or `null` value of `thinking.block_binding.prefix_mismatch_behavior`, a beta setting under `thinking-binding-controls-2026-08-01`.